**Why did `req-2` print before `req-1`?**

*hey, total newbie here. I sent two requests in a Claude message batch with the PHP SDK, `req-1` first, and the results loop gave me `req-2` first. Did I break something?*

Nothing is broken. Message batch results arrive in any order, so the sequence you submitted tells you nothing about the sequence you get back. Each result entry carries the ID you gave its request in `$entry->customID`, and that's the value to match on. One easy way is to index results by it:

```php
$byId = [];
foreach ($client->messages->batches->resultsStream($batch->id) as $entry) {
    $byId[$entry->customID] = $entry->result;
}

$first = $byId['req-1'];
```

With that map, `$byId['req-1']` is the outcome of your first request wherever it appeared in the stream.